On a machine that has poppler installed but lacks liteparse, PDF text can still be pulled out with `pdftotext -layout`. Anthropic's Claude for Healthcare plugin uses exactly this route as a fallback in its doc-extract skill when the one-time `bun install` step was skipped. Binary formats other than PDF get no such fallback there, since doc-extract depends on liteparse for them.